Claude Sonnet 4.5 was called "the best model in the world for building agents" by Anthropic in its September 29, 2025 announcement of context management on the Claude Developer Platform. Anthropic said the announced features, context editing and the memory tool, open up new possibilities for long-running agents. It gave three examples: processing entire codebases, analyzing hundreds of documents, and maintaining extensive tool interaction histories.